**Dynamic workflows, defined**

"Dynamic workflows" is the Claude Managed Agents (beta) term for many agents working through the pieces of a job in phases. The feature fits two shapes of project: a team of agents, and work that fans out. Each agent taking part in a run consumes tokens, which is why the session needs a budget. A Managed Agents budget amount is expressed in cents, so "500" means $5.